# How to run a cross-package task with Claude Code

Suppose you need to rename a function in `packages/shared` that both `packages/api` and `packages/web` call. These steps give Claude Code the reach the job requires while limiting unrelated file reads.

**1. Launch at the top of the repository.**

```bash
cd monorepo
claude
```

The root is the right starting point when a task spans multiple packages or subsystems. From there Claude has access to every file. Of the CLAUDE.md instruction files, only the root one loads at launch, and those in subdirectories such as `packages/web/` load on demand.

**2. Let the language server find the callers.** A rename depends on knowing the function's definition and every place that calls it. A code intelligence plugin lets Claude get those answers from the language server, so it doesn't have to scan files for them.

**3. Bring in code that lies outside the launch directory.** If a separate repository also calls the function, use the `--add-dir` flag or the `additionalDirectories` setting. Claude can then read and edit that repository within the same session. The same two options open up a sibling package when you have started from inside one package instead of the root.

**4. Keep any worktree small.** When Claude creates a worktree for the task, the `worktree.sparsePaths` setting limits the checkout to the directories the task needs. For this rename, those would be the shared package and the two packages that call into it.